**Creative work across separate tools and with Runway Agent: a comparison**

Before Runway Agent, a brand, agency or creator making a 30-second spot with AI still worked across five or six tools, according to Anthropic's case study of Runway. Runway Agent, which uses Claude as its reasoning layer, directs many media models from a single conversation. The table sets the two situations side by side.

| Aspect | Across separate tools | With Runway Agent |
|---|---|---|
| Time | Customer teams spent days on the work | The work often comes together in hours, according to Runway |
| Cost of a finished piece | Even skilled teams often stopped after one hero asset because the budget ran out | A finished piece costs far less to produce |
| Scope | Some creative work was out of reach | Teams can take on that work |

The case study says that time saved is only part of the change, and it ties the wider scope to the lower production cost. Anthony Maggio, Chief Product Officer at Runway, describes the shift this way: "Teams are saying yes to the even more ambitious ideas, the ones that used to die in the planning meeting because nobody had the time or budget to make them."

Runway watches a similar contrast within a user's own history. The figure it values most is how much of their work people trust the agent with as time passes. Early use looks like one shot or a quick idea. Real reliance, in Runway's view, shows when users come back with bigger, more important projects such as full ads, multi-shot films and campaign variations.